A database engineer at a large retailer owes her director an outage write-up tomorrow. She has heard that colleagues elsewhere use a ready-made add-on for this in Claude Cowork, but at her company an administrator controls which add-ons are available, and this one has not been turned on. She assumes she has to wait.

She does not. The Engineering plugin, which supplies the `/incident-response` skill, is optional for drafting an incident postmortem in Claude Cowork. If an admin manages plugins and it isn't available yet, she can skip that step, because the postmortem prompt works without it. She connects her tools, points Claude at a folder containing her template and logs, and asks it directly to reconstruct the timestamped sequence of events, summarize customer impact, identify the root cause and contributing factors, and draft the postmortem in the team's template.